The datapack-builder skill, part of the investment-banking plugin in Anthropic's financial-services repository, lists hardcoded row offsets as a common mistake when Python code generates Excel formulas. It marks both of these lines as wrong, the first for fragile offset-based references and the second for magic numbers:

```python
formula = f"=B{row-15}/B{row-19}"
formula = f"=B{current_row-10}*C{current_row-20}"
```

The skill gives three reasons. Such formulas break silently when rows are added or removed, their correctness is impossible to verify by reading the code, and they make the delivered Excel file very hard to debug.